`mcp_servers` is a Claude Managed Agents (beta) agent field with several spellings across SDKs: `mcpServers` in Java and PHP, `McpServers` in C#, and `MCPServers` in Go. Other fields vary in simpler ways. C# and Go capitalize them as `Name`, `Model`, `System`, `Tools`, `Skills`, `Multiagent`, `Description`, `Metadata` and `Effort`. Ruby writes `system` with a trailing underscore, `system_`.